# Decision guide: Switch automatically or Ask each time in Claude Code

Claude Code can re-run a request on a fallback model when safety classifiers flag it. In `/config`, **Switch models when a message is flagged** offers **Switch automatically** and **Ask each time**. How you work determines which fits.

**You delegate to subagents.** Choose **Switch automatically**. A built-in or custom subagent that Claude starts with the Agent tool does not pause to ask. With **Switch automatically**, or with no choice made yet, its flagged request can re-run on the fallback model while your session's model stays as it was. With **Ask each time**, the subagent can fail with `Agent terminated early due to an API error` and the refusal message. The cost is that your main conversation also switches without asking. Neither choice helps when no fallback model is available, because the subagent can then fail with the same error.

**You run Claude Code non-interactively or through an SDK integration that can't show the prompt.** Under **Ask each time**, a flagged request ends the turn with a refusal, since nobody can be asked.

**You use cloud sessions on the mobile app.** The edit-and-retry option of **Ask each time** isn't supported there. Switch models, or pick the session up in a desktop browser or the desktop app.

**You haven't decided.** Claude Code may raise the question itself the first time a flagged request would switch models in an interactive session, provided `switchModelsOnFlag` is unset. It saves your answer under that key in user settings. Staying on the current model saves `false`, which equals **Ask each time** and so affects subagents too. Dismissing the question saves nothing, and you are asked again next time.